**Q: I just got put in charge of our nonprofit's Claude account settings and I'm a bit lost on the data and policy side. Does Anthropic have anything aimed at someone like me?**

Yes. Anthropic offers an on-demand webinar called "Claude for Nonprofits: An Admin's Guide to Data Handling and AI Policy." It is meant for the admin who manages a nonprofit's Claude settings. The webinar sets out three aims for that person: to answer the question "how does Claude handle our data?" in writing, to put a one-page AI use policy in place, and to invite staff with confidence. The featured speaker is Maria Wang-Faulkner, Partner Success Manager, Beneficial Deployments at Anthropic.